`chat_cowork_unified_metrics.sessions.distinct_session_connector_used_count` is returned by Get Connector Usage (`GET /v1/organizations/analytics/connectors`) for organizations on a Claude Enterprise plan. It measures the same thing as `cowork_metrics.distinct_session_connector_used_count`, namely distinct Cowork sessions in which the connector was used, applied to activity recorded while members had Chat and Cowork unified (Cowork's features inside claude.ai chat) turned on. Date-range queries make it approximate, typically within 2%. On aggregated rows where a distinct count cannot be computed, it is null.